"The flag" is Step 3 of the wage-hour-qa skill in Anthropic's claude-for-legal employment-legal plugin. At this step Claude says plainly whether the answer is clear on the researched rule, is a close call, or depends on law in flux, such as a recent amendment whose effective date should be confirmed. If Claude could not verify that the rule is current, it says so instead of guessing. The sample wording for a borderline duties test recommends classifying the role as non-exempt to be safe, or getting a formal opinion.